ID checking on Claude Models on Google Cloud (Google managed) catches malformed values. A user profile ID, which attributes a Claude request to an end customer, travels in the `anthropic-user-profile-id` header on this platform, and a malformed one produces a `400` error. The check doesn't amount to confirmation of ownership: a request that returns without an error hasn't shown that its ID matches any user profile you created. Send only IDs of your own user profiles, and only from Google Cloud projects you linked.